A library cataloging agent on Claude Sonnet 5 needs more reasoning effort and an extra tool at some point in each long run, and the developer can choose when.

The cheap moment in Anthropic's August 2026 triage-agent test (Claude Sonnet 5, 5-minute cache) was the first request after compaction, which replaces earlier turns with a summary. An effort switch and an added tool made there kept prompt cache reads at 91% of prompt tokens, with re-write costs within $0.01 USD of sessions that changed nothing. The same changes on the request that triggered the compaction lowered reads to 86%.

Other models need a check first. On November 9, 2026, with `prefix_mismatch_behavior` set to `"error"`, adding a tool to `tools` after a compaction returned a 400 error on Claude Opus 5.5 and Claude Fable 5.2 when an earlier thinking block was sent back.